Ingrid coordinates events for a university. While preparing a leadership update on the graduation ceremony, she lists a possible venue conflict and a catering delay, then realizes she has no consistent way to say how serious each one is.

The status-report skill in the Operations plugin, part of Anthropic's anthropics/knowledge-work-plugins repository, gives her report a Risks and Issues table with columns for impact, mitigation and owner. For the method of rating those risks, it points elsewhere. Its instructions say to see the **risk-assessment** skill "for risk matrix frameworks and severity definitions." So Ingrid uses `/status-report` to produce the update itself and looks to the risk-assessment skill for the frameworks and severity definitions she can use to grade the venue conflict against the catering delay.